**Q: To remind Claude about batch tools or the advisor during a long computer use session, I'd have to rewrite the system prompt each time, wouldn't I?**

You wouldn't. Anthropic describes both the batch reminder (a nudge to use `computer_batch` or `browser_batch` for combining actions) and the advisor reminder (a hint that the advisor tool is available for planning) as light-touch context injections, not system-prompt rewrites. Each append costs a few tens of input tokens.

There is a caveat about prompt caching. If your system prompt is already long, or your cache breakpoints are precisely placed, Anthropic advises weighing whether the lift from the nudges is worth the added risk of cache invalidation. Its May 13, 2026 guide to computer and browser use classes these reminders as experimental techniques rather than blanket recommendations.